Fallback means retrying a refused request on another model, and Claude Fable 5.2 users have three ways to do it: server-side fallback, the SDK middleware, or a retry that they write themselves. A refused request is one that returns HTTP 200 with `stop_reason: "refusal"`. Of the three options, server-side fallback carries platform and status conditions. It is in beta on the Claude API and on Claude Models on Google Cloud (Anthropic managed).